**Is there a special resume call or flag for picking up a paused conversation? And what about forking one?**

Resuming needs nothing special: it is an ordinary next request to the Claude API. What matters on models with preserved thinking, such as Claude Opus 5.6, is that `system`, `tools` and the earlier `messages` carry the same values they had before. A difference can invalidate the thinking after it, so persist exactly what you sent and exactly what came back, and replay that.

A fork starts from that same unchanged history. Whatever makes the branch different goes at the end, in one of two places: the branch's first new user message, or a `role: "system"` message placed after that user message, on a model that accepts system messages.